**Q: I run TikTok ads for my shop. Someone told me the growth-pulse skill in Anthropic's Small Business plugin compares my last week of ads with the week before. Is that right?**

Yes. For TikTok Ads, growth-pulse tells Claude to use the native connector and call `report_integrated_get`, covering the last 7 days against the prior 7. For each campaign it pulls spend, impressions, clicks, results and cost per result. The purpose is to put paid spend beside the sales it claims to drive, so the ad figures appear in the same one-page growth report as revenue from tools such as Shopify, Stripe or QuickBooks when those are connected.